Three weeks into a documentation overhaul, a technical writer cannot remember where he put the style guide he uploaded, or which session produced the draft outline he wants to extend.

Redesigned Claude projects include a library for this material. Anthropic introduced it on September 17, 2026, with the beta of the new projects in Claude Code, as a feature alongside the project's memory. The library collects two kinds of things: the files the user adds and the artifacts that Claude produces. His style guide belongs to the first kind and the outline to the second, so both would be gathered there. According to Anthropic, the library makes it easier to find relevant materials and for new work to build on past efforts.